EFS, short for Enterprise Frontier Safeguards, supports a customer-held bucket in Amazon S3 or in Google Cloud Storage. The customer in this arrangement is a customer of a platform, the business that sends that customer's Claude traffic. Holding the bucket in either service doesn't oblige the customer to supply a key, since a key of their own is optional.